# Review: a draft Claude Code cheat sheet for new teammates

The draft under review is meant for developers who use the Claude Code CLI in a terminal:

```text
A. Quick one-time question:  claude "explain this function"
B. Bug fixes:                type "fix the bug"
C. Git:                      exit Claude Code, then commit by hand
D. Questions about the tool: (empty)
E. Learning more:            (empty)
```

**Line A uses the wrong form.** As written, it starts interactive mode with an initial prompt. A one-off query that exits afterward needs the `-p` flag:

```bash
claude -p "explain this function"
```

**Line B teaches a vague prompt.** Anthropic's advice for beginners is to be specific. Please use its recommended example, "fix the login bug where users see a blank screen after entering wrong credentials".

**Line C adds an unneeded step.** Git operations are conversational in Claude Code. A teammate can ask "what files have I changed?" and then "commit my changes with a descriptive message" in the session. More complex operations work as prompts too, such as "show me the last 5 commits", "create a new branch called feature/quickstart" and "help me resolve merge conflicts".

**Line D can be filled in.** Within Claude Code, people get help by typing `/help` or asking a "how do I" question. Claude can be asked about its own capabilities, so "can Claude Code work with Docker?" and "what can Claude Code do?" are valid prompts.

**Line E needs two links.** Claude Code 101 is one of the free self-paced courses on Claude Academy (academy.claude.com). For community tips and support, list the Discord server at www.anthropic.com/discord.